**Q: Claude Tag keeps saying "this credential lists allowed API paths, and this path is not under one of them". I added the path to Path prefixes in the Edit connection dialog and nothing changed. What am I missing?**

**Path prefixes** is a different setting. Changing it in the **Edit connection** dialog doesn't add a path to the authorization server connection's **Allowed API paths**, which is the list this HTTP 403 checks in Claude Tag's federated agent access. Compare the path Claude used with the **Allowed API paths** in your own records. If Claude used the wrong path, have it use one that falls under a listed path. If Claude really needs a path that isn't listed, change the allowed API paths themselves.